The m5-onboard skill in Anthropic's cwc-makers plugin provisions M5Stack devices with seven scripts:

- `onboard.py`: main orchestrator
- `detect.py`: port discovery and chip ID
- `fetch_firmware.py`: M5Burner API and download
- `flash.py`: esptool wrapper
- `install_apps.py`: pushes `.py` files into `/flash/`
- `smoke_test.py`: I2C, LCD, speaker and buttons
- `mpy_repl.py`: shared serial/REPL helpers for paste mode, hard reset and boot-log capture

Two reference files accompany them. `hardware_signatures.md` maps chip and I2C fingerprints to model and firmware, and `uiflow2_nvs.md` lists NVS keys with their types and failure modes.